Who does what when an MCP tunnel in Claude Enterprise is taken down? Removing the connectors comes first and archiving the tunnel comes third, and both happen in claude.ai, where an Owner or Primary Owner does the work. Stopping the tunnel stack is second and deleting the stored credentials is last, and both use commands that you run on every install. These four steps make up tunnel removal, and none starts until the previous one is finished.